**Do I scale `cma-dispatcher` back up with `kubectl` after upgrading?** *I scaled it down by hand, so I assume I reverse that by hand. Self-hosted Claude Managed Agents, Kubernetes.*

Upgrading the sandbox chart does that job: it starts the dispatcher, the component that manages sandboxes, again. Wait until the server chart's `helm upgrade` has succeeded, then run:

```bash
helm upgrade cma kubernetes/chart --namespace cma -f cma-values.yaml --wait
```

Repeat it for every environment, substituting that environment's Helm release name, namespace and sandbox values file.

One kind of cluster takes a different route. On GKE 1.36.3-gke.1767000 or later with sandboxes on the `v1alpha1` API, follow the steps for your GKE version instead of running this command. Every other cluster uses the command above.